Before an integration can download Zoom cloud recordings and transcripts in the way the Zoom plugin for Claude describes, three things must be in place. One is an account setting, namely cloud recording turned on. Another is an endpoint that can receive the `recording.completed` webhook event. The remaining one is a permission scope, and the plugin's Recording & Transcription guide identifies it as `recording:read`.